**Q: We have three apps installed on one Zoom account. Each app gets its own API quota, right?**

No. The Zoom Plugin, a partner-built Claude plugin in Anthropic's knowledge-work-plugins GitHub repository, includes a REST API rate-limits reference, and it says that limits are shared across all apps on an account. Your three apps therefore draw on the same allowance, and a busy one leaves less for the other two. The reference explains that Zoom APIs enforce rate limits to ensure fair usage. It names two things that determine the size of a limit: the category of the endpoint being called (Light, Medium, Heavy or Resource-Intensive in the main REST API) and the type of account (Free, Pro or Business+).